# Troubleshooting Claude Desktop: stuck sessions, blank previews and expired sign-ins

**A Code tab session's working folder is missing.** Claude Desktop v1.18286.0 (2026-07-02) added a "Choose folder" option for this case. Picking a folder forked the conversation into it, and the stuck session was archived.

**A session link opens the "session not found" page.** The link may belong to a different organization. The same v1.18286.0 release put a "Switch organization" option on that page so the link could be reopened under the right one.

**The Code tab's live preview doesn't show the page.** Read the status first. From v1.18286.0, the preview reported its connection and loading status, including when a page arrived but never finished loading and when a server overloaded itself with requests. That version also added browser-style Back, Forward and Reload/Stop controls and a way to close other preview tabs.

**A provider or connector sign-in expired on a third-party (3P) deployment.** Version v1.17377.1 (2026-06-30) improved this for third-party inference providers and connectors. A sign-in prompt appeared whichever type of credential had expired. Connector authentication errors showed in Settings and inline in chat, with a Reconnect action. Background Code sessions stayed signed in across a credential refresh.

**The identity provider rejects the `offline_access` scope.** For 3P deployments that use the `inferenceVertexWorkforceOidc` configuration, v1.17377.1 added an optional subfield, `omitOfflineAccess`, for an administrator to enable in this situation. It has a visible cost: with it enabled, the app prompted for sign-in each time the identity provider token expired instead of refreshing silently. Repeated prompts on such a deployment can therefore be the expected result of the setting.